**Checking how a service authenticates before storing its secret**

Before handing an agent a secret through a placeholder, find out where the target service reads it. A token read from the `Authorization` header works with no extra configuration on a self-hosted Claude Managed Agents server. A token read from another header works only after that header is allowed. A secret that belongs in a URL or a posted body never gets filled in. The component behind this limit is the egress gateway, `cma-egress`, which substitutes environment variable credentials into headers only.